**Condensing history right after a ticket is triaged**

*My support bot moves through stages: intake, triage, resolution. When triage ends I want the chat so far boiled down, and I want my code to pick that moment. Does the Claude API offer something for this?*

Yes, on-demand compaction, a beta feature of the Claude API. Your application chooses the timing. When triage finishes, send one request holding the conversation plus the `compaction` parameter, and Claude returns a summary in place of a reply. You then continue the conversation from that summary, which stands in for the messages it covers.

The request needs the `compact-2026-09-04` beta header and a model that supports the feature, such as `claude-opus-5-6`. The conversation must still fit the model's context window when you ask, so trigger compaction before the history outgrows it.